A configuration file that maps platforms to model IDs needs three distinct strings to cover all six places where Claude Mythos 5.1, a model for verified organizations, runs. Four platforms share one string: the Claude API, Microsoft Foundry and both Google Cloud offerings (Google managed and Anthropic managed) take `claude-mythos-5-1`. The remaining two strings belong to Amazon. For the bedrock-runtime variant the entry is `global.anthropic.claude-mythos-5-1`, and for Amazon Bedrock it is the shorter `anthropic.claude-mythos-5-1`.